A product manager is tracking a Model Context Protocol (MCP) change that her team's integration depends on. The proposal shows `in-review`, and she needs to tell her engineers what could happen next and where to look.

The MCP Core Maintainers decide on a Specification Enhancement Proposal (SEP) that is `in-review`. There are three possible results: they accept it, they reject it, or they return it with feedback, which moves it back to `draft`.

The sponsor, the person acting on behalf of the group that backs the SEP, records an `accepted` or `rejected` outcome in two places: on the pull request and in the SEP header. Her team can check either one. An `accepted` SEP is approved but not finished, since it still awaits specification text, a reference implementation and conformance.